Mei contributes to six repositories at a robotics company. In one of them, the firmware repository, she would like her Claude Code cloud sessions to handle fixes on the pull requests she opens from now on, but the **Auto-fix** toggle there is unavailable.

PR Steward, the Claude feature that watches GitHub pull requests, works on her pull requests in that repository, and that makes the toggle unavailable. For later pull requests, the fix is to set her own PR Steward option to **Off**.

The reach of that option matters for Mei. **Off** covers her pull requests in every repository, so PR Steward is turned off for her in the other five as well as in the firmware repository. The option handles later pull requests; on any pull request that PR Steward is already watching, she must also stop PR Steward there.